**Q: We have three Claude organizations. I assume each one has to file its own application through our vendor's link?**

No, you apply once for the whole company. This holds when a software vendor whose product uses Claude sends you a link to apply for zero data retention or Enterprise Frontier Safeguards (EFS, in beta) in the Verification Portal, Anthropic's site for applying to programs.

Because your company has more than one Claude organization, choose the organization that applies before you open the vendor's link. The link lasts about an hour, so settle that choice ahead of time. You need the Organization Admin role in your company's organization on the Claude API, and also in each organization already linked to it in the portal.